A meal-kit company's support chat tidies its history before each new request: it rewrites a customer's earlier messages to swap in the current delivery address. The app also returns everything Claude produced in previous turns, including its reasoning. On Claude Sonnet 5.6, some conversations fail with a 400 error right after an address change.

The reasoning the app passes back arrives as thinking blocks, and adaptive thinking is always on for Claude Sonnet 5.6 (`claude-sonnet-5-6`). When an application sends thinking blocks back to this model, editing earlier turns of the conversation can produce a 400 error. The address rewrite is exactly such an edit, which makes it the first suspect.

Claude Platform's "Preserved thinking" page, at https://platform.claude.com/docs/en/build-with-claude/preserved-thinking, explains why this happens. The developer should read it before deciding how the app handles changes to past messages.